Agents, commands and settings for a newly created Claude Agent SDK project can be given a home in a `.claude/` directory, but only as an offer to the user, since the step is optional. Along with that offer comes a question about adding example slash commands or example subagents. Both appear as the sixth part of the setup plan in `/new-sdk-app`, the slash command shipped with the agent-sdk-dev plugin.